Team and enterprise admins who want to spell out which channel plugins are allowed in Claude Code can do so with an allowlist. The ability was introduced in Claude Code 2.1.84, released on March 26, 2026, in the form of a managed setting. The name of that setting is `allowedChannelPlugins`.